# Three Zoom Team Chat webhook events compared

A Zoom Team Chat chatbot learns about user activity through webhooks, which are HTTP POST requests that Zoom sends to the bot's configured Bot Endpoint URL. Each request body has an `event` name and a `payload` object. The Team Chat webhook guide in the Zoom plugin, a partner-built Claude plugin in Anthropic's knowledge-work-plugins repository, describes handlers for several events. Three of them are compared here.

| | `bot_installed` | `bot_notification` | `interactive_message_actions` |
|---|---|---|---|
| Trigger | Someone adds the bot to their account | A user messages the bot through a slash command or sends it a direct message | A user clicks a button in a chatbot message |
| Payload fields | `accountId`, `userId`, `timestamp` | `accountId`, `toJid`, `robotJid`, `userJid`, `cmd`, `userName`, `channelName`, `timestamp` | `accountId`, `toJid`, `actionItem`, `messageId`, `userName` |
| Typical work | Initialize bot state, send a welcome message | Process commands, integrate an LLM, send responses | React to the button that was clicked |

The installation payload is the smallest. Its handler can optionally set up a database for the account or greet the user, and it then returns status 200 with `{ success: true }`.

The notification payload is the largest, and the guide marks three of its fields as key. `cmd` holds what the user entered after the slash command, `toJid` says where the response goes (a channel or a DM), and `accountId` identifies the account.

Only the button event carries `actionItem`, a nested object with the button's `text` and `value`:

```javascript
"actionItem": {
  "text": "Approve",
  "value": "approve"
}
```

All three payloads include `accountId`. Of the three, `bot_notification` and `interactive_message_actions` list `toJid` and `userName`, and `bot_installed` lists `userId`.